# Worked example: a study path for building an agent with tools

Priya already makes requests to the Claude API and now wants to build an agent that uses tools. She picks four sections of "Building with the Claude API", a course on Claude Academy, and takes them in course order.

**Step 1: Tool use with Claude.** After an introduction and a project overview, she studies tool functions and tool schemas, then handling message blocks and sending tool results. Later lessons cover multi-turn conversations with tools, implementing multiple turns, using multiple tools and fine grained tool calling. The text edit tool and the web search tool have a lesson each.

**Step 2: Model Context Protocol (MCP).** Here she meets MCP clients, defines tools with MCP, uses the server inspector and implements a client. The remaining lessons deal with defining resources, accessing resources, defining prompts and prompts in the client.

**Step 3: Anthropic apps - Claude Code and computer use.** This section has four lessons: Anthropic apps, Claude Code setup, Claude Code in action, and Enhancements with MCP servers. The last one returns to the MCP topic from step 2.

**Step 4: Agents and workflows.** Priya works through parallelization, chaining and routing workflows, then agents and tools, environment inspection, and the comparison lesson Workflows vs agents. She finishes with the 5-minute Quiz on Agents and Workflows, the seventh of the course's eight quizzes.